Compiling Node addons calls for a native build toolchain, signing the SDK's JSON Web Token (JWT) calls for a backend endpoint, and the Electron and Node toolchain has to be compatible with the selected SDK package. A team embedding Zoom meetings in an Electron app is expected to have all three ready at the outset. They make up the Prerequisites list of the Setup Guide for the Zoom Meeting SDK on Electron, found in the partner-built Zoom plugin in the knowledge-work-plugins repository from Anthropic.